**I want each row in my chat report to link to the conversation in claude.ai. Do I have to build the URL from the chat ID that the Compliance API gives me?**

No, the link is already in the response. Every chat object returned by `GET /v1/compliance/apps/chats` includes `href`, a string with the URL for viewing that chat in claude.ai:

```json
"href": "https://claude.ai/chat/abcdef01-2345-6789-abcd-ef0123456789"
```

Use that value as it comes. The chat's `id` field has a different form, such as `claude_chat_abc123`, and the example URL above ends in a UUID instead, so appending `id` to a base address would not give the same link.